If plugin eval cases show a run error and usually score 0 after you grant Bash or PowerShell, Claude Code may be refusing the runs because it won't execute shell commands unconfined. Linux users should have `bubblewrap` and `socat` installed before starting, and Windows users should move the suite to WSL2, since native Windows offers nothing to confine the shell. The missing piece in these `claude plugin eval` runs (Claude Code v2.1.269 or later) is a sandbox backend.